The Windows Meeting SDK guide in the partner-built Zoom plugin includes a set of quick-check `grep` commands for work on listener classes. The first command below lists all pure virtual methods in the Zoom SDK headers. The second finds a method's signature, using `onAuthenticationReturn` as the method. The third verifies that an implementation has all methods, since its `override` lines should match the SDK's method count.

```bash
grep "= 0" SDK/x64/h/*.h
grep -A 5 "onAuthenticationReturn" SDK/x64/h/auth_service_interface.h
grep "override" src/AuthServiceEventListener.h
```